**Our coding agent on Claude Opus 5.5 chains a dozen tool calls while the UI shows nothing. Is there a switch that exposes what it's up to, without dumping its reasoning?**

Yes: progress updates, the brief notes Claude writes between tool calls about what it found and what comes next. They're a beta on select models, Claude Opus 5.5 among them. On the Messages API, set `thinking.display` to `"updates"` and send the beta header `thinking-display-updates-2026-08-18` with each request. In the Python SDK:

```python
response = client.beta.messages.create(
    model="claude-opus-5-5",
    max_tokens=16000,
    thinking={"type": "adaptive", "display": "updates"},
    betas=["thinking-display-updates-2026-08-18"],
    tools=tools,        # your tool definitions
    messages=messages,  # the conversation so far
)
```

Each update arrives as its own thinking block, so render every thinking block that contains text. The reasoning blocks stay empty with this setting.